**Anthropic Ruby SDK 2.16.0: Claude Managed Agents on Amazon Bedrock**

Anthropic Ruby SDK 2.16.0 was released on 2026-12-01. Its API features were support for Claude Managed Agents on Amazon Bedrock and a new error code, `storage_not_ready`. The release also had one performance improvement, in the client, which decoded large streaming events faster than it had before.